`processed_at: null` on a Claude Managed Agents stream event means queued. A client-sent `user.message` or `user.interrupt` shows that value while it waits behind earlier events. Once the agent processes the event, `processed_at` holds an ISO 8601 timestamp marking when processing finished. Every event on the stream carries the field. The queued state does not apply to `user.define_outcome`, `user.custom_tool_result` or `user.tool_result`, which are echoed with a timestamp already set, and a `user.interrupt` sent while the session is paused at its budget never appears.